**Q: We're planning to add a dozen team leads as smart reports delegates on Claude Enterprise. I'm assuming each one gets their own monthly allowance of reports, right?**

That assumption is mistaken. Delegates, the people allowed to run smart reports for assigned groups, departments, or cost centers without being admins, draw on the organization's limits. Every report a delegate runs counts toward your organization's monthly smart reports limit. Delegates also share the same limit on how many reports can be running at once. Adding twelve team leads therefore means twelve more people using the same monthly limit and the same concurrent limit, which is worth telling them when you set up their access.